A developer at a video studio is adding a rendering tool to the studio's Model Context Protocol (MCP) server. Her first idea was to reply to `tools/call` with a line of text such as "started, check back later" plus a made-up job number, but no client would know what to do with it.

MCP Tasks defines a standard reply for this case. In response to a supported request such as `tools/call`, the server returns a `CreateTaskResult`, which clients recognize by `resultType: "task"`. It holds four things: a `taskId`, an initial status (such as `working`), a TTL (time to live), and a suggested polling interval.

Order matters in her implementation. The task is durably created before the response is sent, so her server must record the task first and only then reply. The client, which declared the `io.modelcontextprotocol/tasks` capability, follows up with `tasks/get`.